Sensitivity label blocking for Claude for Excel, PowerPoint, Word, and Outlook (Enterprise plans, sign-in with a Claude organization account) depends on the add-in loading the organization's list of blocked Microsoft Purview labels. If the add-in cannot load the list, for example the first time it is opened on a device, Claude may read and work with content that has a blocked label until the list loads. The case differs in Excel, PowerPoint, and Word when the device already knows that the organization blocks labels: a failed load then shows "Can't check your organization's policy".